**I see Delete in the row menu on the OAuth apps page and Delete app inside Settings. Is one of them a gentler way to retire a Linked billing app?**

No, both delete the app. For the first route in the Claude Console, open the app's **Settings** tab, save or discard any unsaved changes, click **Delete app** under **Danger zone**, and confirm with **Delete app**. The second is **Delete** in the app's row menu on the OAuth apps page.

Deleting a Linked billing app (Claude Platform OAuth, beta) unlinks every customer and can't be undone. Anthropic doesn't email your customers about it, so tell them yourself before you click either one.